An add-on appeared in a librarian's Claude app without her doing anything. She wants to know what it does, perhaps pause it for a week, and maybe get rid of it, but she worries that it will simply reappear.

The add-on is a plugin, a package of capabilities such as skills, slash commands, sub-agents, and hooks, and her administrators set it to install automatically. In Claude Desktop for Claude for Government, she goes to **Plugins** and opens the installed plugin. There she can see what it provides, turn it on or off, or remove it. Turning it off suits the one-week pause, since she can turn it on again. If she removes it, it stays removed on that device, and this holds even for plugins that administrators set to install automatically.